**Before and after: caching a product-catalog assistant on the Claude API**

A store's assistant builds each Claude API request from four parts: tool definitions that never change, catalog notes regenerated daily, inventory rows retrieved for this query, and the shopper's one-off question. Requests are independent of each other.

**Before.** The request carried only the top-level field that enables automatic prompt caching:

```json
"cache_control": {"type": "ephemeral"}
```

Automatic caching sets exactly one breakpoint (the end of the cached prefix), on the last cacheable block. Here that position comes after the rows and the question, which no later request repeats. Each call therefore paid the cache-write premium on bytes that were never read back, a pure surcharge. The `usage` object gave it away: `cache_creation_input_tokens` appeared on every response, and `cache_read_input_tokens` never covered the whole shared prefix.

**After.** The top-level field is gone, and explicit markers sit on the blocks where stability changes:

```json
"system": [
  {"type": "text", "text": "<fixed instructions>", "cache_control": {"type": "ephemeral"}},
  {"type": "text", "text": "<daily catalog notes>", "cache_control": {"type": "ephemeral"}}
]
```

The rows and the question follow in `messages`, unmarked.

Two separate rules produced this layout. First, when requests share a prefix and differ in a unique tail, the breakpoint goes at the end of the shared portion, which here is the catalog notes. Second, a prompt whose parts change at different rates has several stability boundaries, and a single automatic breakpoint cannot cover them. Tools render before `system`, so the first marker caches tools and fixed instructions together, and the daily catalog refresh leaves that earlier prefix unchanged.